Work on automated journeys in an Attentive account is covered by several named tools that an assistant such as Claude can reach. Creation appears as `create_journey` and `create_journey_draft`, and nodes are handled by `add_journey_node` and `delete_journey_node`. The remaining three in this group are `get_journey`, `archive_journey` and `delete_journey`. These seven are among the tools that the Attentive MCP server lists in the Claude marketplace.